**On-call runbook question. Exchange timed out, second try said `invalid_grant`. Should the runbook send the customer straight back to approve?**

Add a lookup first. In Linked billing (Claude Platform OAuth, beta), a first attempt that reached `auth.claude.com` makes the retry return `invalid_grant`, and that error doesn't tell you whether a connection exists. Check whether the customer is linked, for instance in the Claude Console under **Linked customers** on your app's **Overview** tab. When there's no link, start over from the pushed authorization request, the step that begins the approval flow, since the old code can't be used again. When there is a link, the runbook needs a separate branch, because you're missing the connection ID and OAuth tokens, and recovering depends on the scopes you asked for.